`ZoomCCChatListener` is the listener registered with `service.addListener` in the Android Contact Center chat pattern of the partner-built Zoom plugin (anthropics/knowledge-work-plugins). The Kotlin example overrides six of its callbacks and leaves each body empty. They cover the unread message count, client events, the end and start of an engagement, login status, and errors:

```kotlin
service.addListener(object : ZoomCCChatListener {
    override fun unreadMsgCountChanged(count: Int) {}
    override fun onClientEvent(event: ClientEvent) {}
    override fun onEngagementEnd(engagementId: String) {}
    override fun onEngagementStart(engagementId: String) {}
    override fun onLoginStatus(status: IMStatus?) {}
    override fun onError(error: Int, detail: Long, description: String) {}
})
```